**Code review: a first attempt at an orchestration mode (Python, Claude API)**

The pull request adds a session-level mode in which the agent fans substantive tasks out to parallel subagents through a Workflow tool. The core of the change:

```python
SYSTEM_PROMPT = (
    "You are a helpful general-purpose agent. Answer the user's request directly."
)

def system_for(mode_on):
    if mode_on:
        return SYSTEM_PROMPT + " Orchestration mode is on."
    return SYSTEM_PROMPT
```

**Comment 1: don't rewrite `system`.** This function alters the top-level `system` field on each toggle. Anthropic's pattern holds that field constant so the cached prefix remains intact, and announces the mode in a mid-conversation system message. Check that our model and platform support such messages.

**Comment 2: use three messages on a schedule.** We need the full enter text once at activation, a one-line refresher only after several user turns, and an exit notice once at deactivation. Anthropic's example names these `MODE_ENTER`, `MODE_REFRESH` and `MODE_EXIT`, with `TURNS_BETWEEN_REFRESHERS = 10`.

**Comment 3: the enter text needs content.** "Orchestration mode is on" gives no direction. The reference wording asks for the most exhaustive, correct answer over the fastest, calls for the Workflow tool on all substantive tasks, sizes each workflow to the problem's natural decomposition instead of the tool's maximum, and reserves solo work for conversational or trivial turns.

**Comment 4: the ticket asks for the "orchestration parameter".** The Claude API has none. The mode is a combination of an effort level, the system-message reminder, and standing consent in the orchestration tool's description.

**Comment 5: effort.** Pick a documented value like `xhigh`, because no undisclosed level exists beyond the documented set. Setting it at the top level of every request works without a beta header.